# Worked example: a Claude apps gateway organization moves everyone to Claude Enterprise

An IT team runs Claude Desktop on a cloud provider, with settings delivered by a Claude apps gateway. The gateway has a catch-all policy and a second policy for engineers that sets `codeSessionRetentionDays`. The plan is to move every user to Claude Enterprise.

**Retention on the gateway.** Chats and sessions deleted by retention keys can't migrate, so the team raises the values to `3650` before updating the app. On a gateway the task key goes by its earlier name, `coworkSessionRetentionDays`, in place of `taskSessionRetentionDays`. The team sets it alongside `chatSessionRetentionDays` and `codeSessionRetentionDays` in the catch-all policy, then again in the engineers' policy, since every policy that sets any of these keys needs them. Off a gateway, the rule is to use whichever name the configuration has, and to set both values when both names appear.

**Skills.** In **Organization settings > Plugins & skills > Policy**, the team turns on **User-created skills** and **Skill and plugin security scanning**. The first is enough for plugins and plugin marketplaces, but skills need the pair. The engineers hold a custom role, so it receives the skills permissions in **Organization settings > Roles**.

**Controls and folders.** Next the team replaces the cloud provider security controls that stop applying in Claude Enterprise. It has set `allowedWorkspaceFolders`, so it checks that list as well.

**Exports.** Because everyone is moving, users save the designs and slide decks they need to files before the configuration change.

**Gateway shutdown.** The gateway keeps running after the change. It's retired only once every user has migrated and no computer's Claude Code still uses it.